**Q: Using the Claude TypeScript SDK, I put some custom settings on an entry in my fallback list. They seem to have no effect when I stream. Is this a bug in my config?**

Your config is probably fine; this is how streaming works there. With client-side fallback, the beta Claude Platform middleware that retries refused requests on your listed models, the TypeScript SDK takes only `model` and `speed` from a fallback entry in a stream. Other settings on the entry are ignored. The C#, Java, and Ruby SDKs behave the same way.

There are two fixes. Set the value on the request itself instead of on the entry, or turn off streaming for that request.